A regional manager for a group of apartment buildings keeps her records in Yardi and already uses Claude for drafting and analysis. She wants to know whether Claude can work with current figures from that system, and what she should search for.

The name to look for is Yardi Virtuoso, a plugin listed in the Claude marketplace under the tagline "Real-time Yardi data & insights". According to its listing, Yardi Virtuoso provides secure, real-time access to Yardi data and tools through Claude. That description covers both parts of her question: the data is described as real-time, and Claude is the place where she reaches it. The words "secure" and "real-time" are the listing's own claims. The listing page, at claude.com/marketplace/plugins/yardi-virtuoso, carries an "Add to Claude" link that opens in a new tab.